**The thumbprint for `aws iam create-open-id-connect-provider`**

`aws iam create-open-id-connect-provider` requires a thumbprint, according to the claude-for-msft-365-install setup guide for the Claude Office add-in. The guide notes that AWS validates major identity providers through its own trust store, but the parameter still can't be omitted. It obtains the SHA-1 fingerprint of the certificate for `login.microsoftonline.com` by piping `openssl s_client` into `openssl x509`, and passes the result as `--thumbprint-list "${THUMBPRINT}"`.

```bash
THUMBPRINT=$(openssl s_client -servername login.microsoftonline.com \
  -connect login.microsoftonline.com:443 </dev/null 2>/dev/null \
 | openssl x509 -fingerprint -sha1 -noout | cut -d= -f2 | tr -d ':')
```